Agent Platform's request-response logging keeps your Claude prompts and completions on Claude Models on Google Cloud (Google managed), and turning it on gives no access to your content to either Google or Anthropic. Data sharing, which does give Anthropic access to Claude Opus 5.6 prompts and responses, is a different setting. When a `setPublisherModelConfig` request changes logging and data sharing should remain on, include `updateMask` with the value `loggingConfig`.